For each platform, a config file in a library-cataloguing service lists the Claude models allowed for customers who pick the holder of their own safety data. The developer filled in model names for four platforms and then found no names to copy for Claude Platform on AWS.

Nothing is missing. The arrangement is Enterprise Frontier Safeguards (EFS), which stores eligible customers' safety data in a bucket that the vendor or the customer holds. Claude Platform on AWS is the only platform whose EFS support for customer traffic reads "All models". The Claude API, Amazon Bedrock (bedrock-runtime), and the Anthropic managed and Google managed Claude Models on Google Cloud each give model names instead.

The AWS support is in beta and applies to the Messages API. Setup on Claude Platform on AWS follows the steps called "Setup on other platforms", and offering EFS requires Anthropic's approval.